**Q: What do I need in place before the Aikido Security plugin will run in Claude Code?**

There are two requirements for the Aikido Security plugin, which adds security scanning to Claude Code: Node.js 18 or later, and an Aikido API key. A Node.js version older than 18 does not meet the requirement. The API key comes from app.aikido.dev, under Settings → Integrations → IDE Plugins. After installing the plugin, you configure the key with the setup command, substituting your own key for the placeholder:

```
/aikido:setup your-api-key
```